Sending the same Claude API call again later is the response to two failures in the Anthropic Python SDK's error pattern. One is a fault on the server, recognized by `e.status_code >= 500` on a caught `anthropic.APIStatusError`. The other is a rate limit, where the response headers can state the delay: `int(e.response.headers.get("retry-after", "60"))` converts the `retry-after` header to whole seconds and falls back to 60 if no such header arrived. That second case is caught as `anthropic.RateLimitError`.